**`claude_project_id` next to a tag grouping: how to total the rows**

`claude_project_id` can join `tags.claude_apps[cost_code]` as a second grouping in a Usage and Cost Analytics API cost report, as in this Python SDK argument:

```python
group_by=["tags.claude_apps[cost_code]", "claude_project_id"]
```

For each tag value, the rows with a project ID add up to the part of its cost that comes from projects. Check the limits on grouping by `tags.claude_apps` before adding a dimension or changing the range. Eligible Claude Enterprise organizations have these reports in beta.